Three weeks after rollout, a support-center manager notices that many agents never installed the Salesforce plugin in Claude Desktop. He asks IT whether it can simply appear on everyone's machine.

What he sees follows from the standard setup. When the Salesforce plugin marketplace uses the ref `claude-prod-ga` and has no installation preference, it stays **available**, and each user has to install the plugin once. This holds whether the marketplace was added in the Enterprise Admin Console or through MDM or a bootstrap server.

To have the plugin installed on every device without user action, IT changes two things in the marketplace entry. The installation preference becomes `auto_install`. The ref becomes a full 40-character commit SHA in place of `claude-prod-ga`; the SHA is required for this option.